Claude Opus 5 takes text and images in and produces text out. Its training data cutoff is May 2026, and so is its reliable knowledge cutoff, the date through which a model's knowledge is most extensive and reliable. Every model in the current lineup has a later knowledge cutoff. Claude Fable 5.2 and Claude Haiku 5.5 reach Jun 2026, and Claude Opus 5.6 and Claude Sonnet 5.6 reach Oct 2026.